**Surely a service account token is the right credential for a bot?**

*I've always given automations service accounts. For Claude Tag's Asana connector I was going to use an Asana service account token. Any reason not to?*

Yes: avoid it here. An Asana service account token carries access across your whole organization, and Asana's own guidance is to steer clear of it. For the Claude Tag Asana connector, use a personal access token instead, created from a dedicated Asana seat for Claude on whichever Asana plan you have. Give that seat access to only the projects and teams Claude needs, then enter its token in the connector's "Claude's personal access token" field.